**How do I check mid-month whether my clients are going to blow through their ad budgets, using Windsor.ai in Claude?**

Run `/pacing`, a command in the Windsor.ai for Paid Media plugin from the Claude marketplace.

```
/pacing
```

The command shows month-to-date ad spend against budget for every connected account, client or brand. It also identifies the ones that are projected to over-spend or under-spend. Both directions are covered, so an account heading for a shortfall against its budget is picked out just as an account heading for an overrun is.